`name`, `model`, `tools`, `mcp_servers` and `skills` are the YAML frontmatter fields of a Claude Managed Agents agent file, which lives at `agents/<name>.md`. Whatever Markdown follows the frontmatter is the agent's system prompt.

```markdown
---
name: ...
model: ...
tools: ...
mcp_servers: ...
skills: ...
---
The system prompt is written here.
```

The environment, which is the sandbox configuration, is not part of this file. It has its own definition in `environments/<name>.yaml`.